**Semrush Skills - Automations.app: Scope and Contents**

Semrush Skills - Automations.app is a plugin in the Claude marketplace, found at claude.com/marketplace/plugins/semrush-skills-automations-app. Its listing describes it as a way to plan search engine optimization (SEO) workflows in Semrush, and it names eight areas of work: keyword research, competitor analysis, technical audits, rank tracking, backlinks, content optimization, reporting, and API cost review.

Under the heading "What's included," the listing names six skills:

- `semrush-api-budget-review`
- `semrush-backlink-audit`
- `semrush-backlink-gap`
- `semrush-keyword-gap`
- `semrush-keyword-research`
- `semrush-on-page-opportunities`

Two of them deal with backlinks, which are links that point to a site from other sites. Another two deal with keywords, one covers on-page ideas, and one covers the Semrush API.

The first two skills in the list each come with a stated boundary. According to its description, `semrush-api-budget-review` plans a review of four things: Semrush API quota, entitlement, licensing, and read-only queries. It does this planning without executing requests, so the skill does not run the queries that it reviews.

For `semrush-backlink-audit`, the boundary concerns judgment. The skill reviews the findings of Semrush Backlink Audit and draws a line between two categories, suspicious signals on one side and evidence requiring expert escalation on the other. A finding in the second category is one that calls for an expert's attention.